The `auto` type of `tool_choice`, which the Claude API uses by default, does not oblige Claude to call a tool even when `disable_parallel_tool_use: true` accompanies it. The flag acts as a ceiling: each response holds one tool call at most. A response with no tool call, made up of plain text only, remains possible, so application code should be ready for both results.

```json
{"type": "auto", "disable_parallel_tool_use": true}
```